An unexpected prompt cache write on a resumed turn may trace back to an edited token limit or to JSON field order in the request. Either can trigger it when the beta Resumable Messages feature runs on Claude Models on Google Cloud (Google managed). The token limit in question is `max_tokens`. Go and C# developers know it as `MaxTokens`, Java developers set it with `.maxTokens()`, and PHP developers write `maxTokens`.